**Q: Does ZDR eligibility flow downstream? One of our eligible clients uses Claude for its staff tools and also inside an app that it offers to its own customers.**

It doesn't flow downstream. When an end customer (a company that buys from your platform) is eligible for zero data retention (ZDR) and also serves Claude to customers of its own, only its internal use can get ZDR. On the models that your Platform Zero Data Retention terms cover, this client's traffic therefore ends up in both groups. The staff-tool requests can go through your workspace with ZDR. The requests from the app that it offers to its customers must go through the workspace with 30-day retention, the same one you use for end customers who aren't eligible.